**Timeline: one participant's safety monitoring under Anthropic's clinical trial protocol skill**

This timeline follows the adverse event (AE) rules that the clinical trial protocol skill in Anthropic's life-sciences repository gives Claude for drafting a protocol.

- **Screening.** Women of childbearing potential (WOCBP) take a serum β-hCG pregnancy test.
- **Consent to first dose.** The protocol names one of two starting points for AE collection: informed consent or the first dose. An AE that occurs between consent and the first dose is captured as a baseline condition in the medical history.
- **Each scheduled visit.** AEs are assessed per the Schedule of Activities. The investigator asks, "Have you had any health problems since your last visit?" and also takes in symptoms that the participant volunteers. WOCBP have urine pregnancy tests at visits after screening.
- **Between visits.** Participants report new symptoms immediately, using the 24/7 contact number on their wallet card.
- **Within 24 hours of learning of an AE.** The site documents it in the medical record (source documentation) and the electronic Case Report Form (eCRF).
- **Weekly or monthly, typically.** Non-serious AEs reach the sponsor by scheduled data transmission, and the sponsor watches the data for trends and signals.
- **If a pregnancy occurs.** Whether in a female participant or a male participant's partner, it is reported to the sponsor within 24 hours of awareness, on a form giving estimated conception date, estimated due date and test result. Confirmation of pregnancy stops the intervention immediately, with no further doses.
- **After an AE starts.** It is followed until resolution, stabilization or a determination that it is unlikely to resolve. A serious adverse event is followed to resolution or stabilization.
- **Study completion.** Ongoing AEs are followed until they resolve or for at least 30 days after the last dose.